# Questions and answers on Zoom REST API failures

The answers below reflect the common-errors reference in the partner-built Zoom plugin for Claude, found in Anthropic's knowledge-work-plugins repository.

**Why does a User OAuth app get code 1001 when looking up a user by email?**
That 404, with a message beginning "User does not exist:", comes from supplying a `userId` where the `me` keyword belongs. The app should request `https://api.zoom.us/v2/users/me` with the user's Bearer token rather than appending an email address to `/v2/users/`.

**Which meeting UUIDs need special encoding?**
Any UUID that begins with `/` or has `//` inside it must be encoded twice:

```javascript
const encoded = encodeURIComponent(encodeURIComponent(uuid));
fetch(`https://api.zoom.us/v2/meetings/${encoded}`, { headers });
```

**What does "Invalid field" mean on `duration` or `email`?**
On `duration` it signals a value that is too long, and the maximum varies by Zoom plan. On `email` it signals an invalid email format.

**How can an app see its rate-limit status?**
It can read two response headers:

```javascript
const remaining = response.headers.get('X-RateLimit-Remaining');
const type = response.headers.get('X-RateLimit-Type');
```

**What should an error log contain?**
The reference recommends logging with context. Its `logApiError(error, context)` example builds this entry:

```javascript
const logEntry = {
  timestamp: new Date().toISOString(),
  status: error.status,
  code: error.code,
  message: error.message,
  context: {
    endpoint: context.endpoint,
    method: context.method,
    userId: context.userId
  }
};
```

The function prints the entry as JSON with `console.error`. A line that would forward it to a monitoring service, `// monitoring.track(logEntry);`, is present but commented out.